The clinical-note-extract skill in Anthropic's anthropics/healthcare repository does not solve OCR or scanned-document quality. Its `failure-modes.md` states that if the input is a low-quality scan, extraction quality is bounded by OCR quality. The skill's records hold explicit nulls with a reason, and it directs that illegible spans of a clinical note be flagged this way:

```
null_reason: "mentioned_unclear"
```